**`Executors.newCachedThreadPool()` as the pre-Java 21 completion executor**

`Executors.newCachedThreadPool()` is the executor to pass to the Anthropic Java SDK's `completionExecutor` method when async callbacks block and the runtime is older than Java 21. From Java 21 on, virtual threads are available and `Executors.newVirtualThreadPerTaskExecutor()` can be used. The `completionExecutor` method, which sets where chained callbacks run, is in the latest version of the SDK.

```java
AnthropicClientAsync client = AnthropicOkHttpClientAsync.builder()
    .fromEnv()
    .completionExecutor(Executors.newCachedThreadPool())
    .build();
```